**Q: Can Claude pull my saved credit card from 1Password at checkout? And what about sites with those six-digit authenticator codes?**

One-time codes work, but cards don't. 1Password for Claude supports two item types: logins and one-time codes (TOTP). Other 1Password item types, such as credit cards and identities, aren't supported.

So during a shopping task, 1Password can fill your store login and its one-time code after you approve the request, but it won't supply a saved payment card or identity item through this integration. 1Password for Claude is in beta for Pro, Max, Ultra, Team and Enterprise plans, using Claude Desktop on macOS with Claude in Chrome.